**How earnings-preview-single cites transcripts**

The S&P Global plugin's earnings-preview-single skill, found in Anthropic's financial-services repository, sets a fixed citation format for claims drawn from an earnings call transcript, meaning quotes, management commentary and guidance. The report appendix must contain the verbatim excerpt sentence. It must also identify the transcript by its full name and by the `key_dev_id`, the identifier that was used to fetch it. The format is:

```
"[verbatim quote]" — [Speaker], [Title]. Source: [Q# FY#### Earnings Call Transcript] (key_dev_id: [ID])
```